**Translating an EFS example out of Python**

Rewriting a Python Admin API example for Go or C# means looking for `InferenceDataPrivacy`, with a capital first letter. For Java or PHP the name starts in lowercase: `inferenceDataPrivacy`. Both refer to one workspace setting, the one that assigns a customer-owned Google Cloud Storage bucket under Enterprise Frontier Safeguards (EFS), a beta offering, and that Python writes as `inference_data_privacy`.